**Q: Monthly unique users per connector: add up the daily numbers?**

No, request the range instead. In the beta Get Connector Usage endpoint of the Claude API (`GET /v1/organizations/analytics/connectors`, Claude Enterprise plan, `read:analytics` scope), `distinct_user_count` is the number of distinct users who used the connector on the requested day. Adding days together could count one person repeatedly. In date-range mode, set with `starting_date` (inclusive) and `ending_date` (exclusive), the field is recomputed as an exact distinct count over the window and is never a sum of per-day values.

```bash
curl 'https://api.anthropic.com/v1/organizations/analytics/connectors?starting_date=2026-08-01&ending_date=2026-09-01' \
    -H "Authorization: Bearer $ANTHROPIC_API_KEY"
```